Scoring a retrieval augmented generation (RAG) pipeline from question to final answer takes a pass-or-fail decision on each response. In a recorded run over 100 questions, one model, Claude 3 Haiku, wrote the answers, and another, Claude 3.5 Sonnet, checked each against a reference called the Correct Answer. The checker wrote an `<explanation>`, followed it with an `<is_correct>` value of `true` or `false`, and wrapped both in `<content>` tags:

```xml
<content>
<explanation>The Generated Answer is incorrect. ...</explanation>
<is_correct>false</is_correct>
</content>
```

This judging step is the end-to-end evaluation of the Claude Cookbook RAG guide from July 2024.